**Q: I'm new to Claude Code plugins and keep seeing `${CLAUDE_PLUGIN_ROOT}` and `plugin.json` mentioned. My guess is that the first one has to do with file paths and the second is the manifest. Have I got that right?**

Yes, both guesses are correct. The README of the plugin-structure skill, which belongs to the plugin-dev toolkit in anthropics/claude-plugins-official, describes `${CLAUDE_PLUGIN_ROOT}` as the means of writing portable path references in a Claude Code plugin. It identifies `plugin.json` as the plugin manifest. The skill treats both as core subjects: its SKILL.md file covers `${CLAUDE_PLUGIN_ROOT}` usage and the manifest's fields, and its reference file manifest-reference.md gives a complete field reference for `plugin.json`, including path resolution rules.